**Dollars or minutes: which runs out first?**

An eval-based comparison of speed changes on the Claude API can be capped by money or by time, and its plan should say which cap binds. Until something has run, only an estimated range is possible, built from token counts in the code or logs plus freshly fetched Pricing and Models Overview pages. Measured cost per request takes over for the current setup, called the baseline, after its run, and real stage costs update the plan from then on. This rolling estimate is the pricing step of a measured latency search.